**Await the stream first, then turn on accumulation?**

*My habit in Rust is to await a call, bind the result, and configure it afterward. So with the Claude API SDK I planned to await `create_stream(params)` and then call `accumulate()` on whatever comes back. Sound right?*

Reverse those two steps. In the Claude API Rust SDK, `accumulate()` goes directly onto `client.messages().create_stream(params)`, and `.await?` follows it:

```rust
let mut stream = client.messages().create_stream(params).accumulate().await?;
```

Read left to right, the line builds the streaming call, asks for accumulation, and only then awaits. Accumulation is what makes the stream build the final message alongside its events, which you later retrieve with `stream.final_message().await?`. Calling `accumulate()` ahead of `.await` is the order to use.